# Session Threads in the Managed Agents API for Amazon Bedrock

The beta Managed Agents API for Amazon Bedrock addresses a session thread through its session. Each thread path begins with `/anthropic/v1/sessions/{session_id}/threads`, where `{session_id}` identifies the session. A path that concerns one particular thread continues with `{thread_id}`, the identifier of that thread.

Three operations act on the threads themselves:

```http
GET  /anthropic/v1/sessions/{session_id}/threads
GET  /anthropic/v1/sessions/{session_id}/threads/{thread_id}
POST /anthropic/v1/sessions/{session_id}/threads/{thread_id}/archive
```

The first request is List Session Threads. It lists the threads of a session, and `{session_id}` is the only parameter in its path. The second is Get Session Thread, which retrieves a single thread and has both identifiers in its path. The third is Archive Session Thread, which archives a thread. Its path is the single-thread path with `/archive` appended, and it is the one operation of the three that uses POST. Listing and retrieving are both GET requests.

A thread is also tied to an agent. The type `BetaManagedAgentsBedrockSessionThreadAgentEntry` represents the resolved agent that a `session_thread` runs, and it is defined by this equation:

```
BetaManagedAgentsBedrockSessionThreadAgentEntry = BetaManagedAgentsBedrockSessionThreadAgent
```

The two names differ only in the `Entry` suffix. A developer who meets the longer name can read it as `BetaManagedAgentsBedrockSessionThreadAgent`, because the entry type is defined as equal to that type.